**`anthropic.session.id` and `anthropic.session.thread.id` on tool spans**

`anthropic.session.id` holds the Managed Agents session ID on Claude's OpenTelemetry tool spans. It is absent for any tool use outside a Managed Agents session, for example a tool use on the Messages API or in the Anthropic SDK's Messages tool runner.

`anthropic.session.thread.id` holds the session thread ID and has a narrower scope. Among tool spans, only the SDK spans from the session tool runner have it, and even there it is absent when the tool use happens on the session's primary thread.